**Sending a base64 PDF to Claude with the C# SDK**

*I have a PDF already encoded as a base64 string and want Claude to summarize it. What does the message look like in C#, and where do I put the media type?*

Build a user message whose content is a list with two blocks: the document, then your instruction. With Anthropic's C# SDK:

```csharp
new UserMessageParam {
    Content = new List<ContentBlockParam> {
        new DocumentBlockParam { Source = new Base64PdfSource { Data = base64String } },
        new TextBlockParam { Text = "Summarize this PDF" },
    },
}
```

You can skip the media type. `Base64PdfSource` fills in `MediaType = "application/pdf"` and `Type = "base64"` automatically, which leaves `Data` as the property you set. Add this message to `Messages` on your request.